**`"preset": "none"` in Claude Code's `sandbox.credentials`**

Giving `sandbox.credentials.preset` the value `"none"` leaves common credential locations, such as `~/.ssh` and `~/.aws`, readable to sandboxed commands. Claude Code's own sign-in token files become readable too. The key needs Claude Code v2.1.341 or later. In `~/.claude/settings.json` it looks like this:

```json
{
  "sandbox": {
    "credentials": {
      "preset": "none"
    }
  }
}
```

While `filesystem.allowManagedReadPathsOnly` is on, Claude Code honors `"none"` only from managed settings, the ones an organization deploys.